**Q: Is `claude mcp add-json` only for remote servers with a URL? Mine is a local CLI program that needs arguments and an environment variable.**

It handles that case too. Claude Code's `claude mcp add-json` accepts a stdio MCP server when you set `type` to `stdio` and describe the program with three fields: `command` for the executable, `args` for its arguments, and `env` for environment variables.

```bash
claude mcp add-json local-weather '{"type":"stdio","command":"/path/to/weather-cli","args":["--api-key","abc123"],"env":{"CACHE_DIR":"/tmp"}}'
```

Here `args` is an array of strings and `env` is an object of names and values. Keep the JSON properly escaped for your shell and within the MCP server configuration schema, then confirm with `claude mcp get local-weather`.